**The banner "Claude can’t read your saved key"**

If Claude Desktop, configured for third-party inference, displays **Claude can’t read your saved key** and will not start sessions, the user must enter the API key and restart the app. This happens when saved configuration files are carried over from a different device or OS user account. Wherever the device's secure storage is available to the app, the key is encrypted for the account that originally saved it. For that reason, disk images, profile templates, and setup scripts should never provision a new device or account with files taken from `configLibrary/`.